# Side by side: personal and service account keys by scope in Terraform

A personal key belongs to a user and a service account key to a service account. Some of these keys are scoped to the whole organization instead of one workspace, and the Anthropic Terraform provider treats those differently on the Claude API. A wider scope doesn't mean wider coverage.

| Task | Organization-scoped key |
| --- | --- |
| Managed Agents resources | Only when the provider block sets `workspace_id` |
| Workspaces | Only when the key's user or service account has the admin organization role |
| Changing workspace members, external keys or OpenTelemetry destinations | Use a credential with `org:admin` instead |
| Service accounts, workspace service accounts, federation resources | Not possible |

The first row depends on one argument. Without `workspace_id`, the provider handles the key as an organization-level credential. With it, the key acts in the named workspace, and the provider stops with an error if the key can't use that workspace.

The third row hides a delayed failure. Picture an apply that swaps the credentials of an `anthropic_telemetry_destination`, and the API refusing the key. The destination is left with its previous credentials. Exports continue until your observability platform revokes those credentials, and then they stop.

A personal key scoped to a single workspace raises another question, which is its owner's role. That role limits the key, including on skills and on reading environments. Logins are role-bound too, with rules that vary by resource: a login needs at least a developer role for skills, reads included, and no developer role for memory stores or memories.